A hobbyist ran a broad permissions command across `/tmp` on his Mac while tidying up. The next time he launched Claude Code, it exited with a message that `Temp directory /tmp/claude-501 is not readable` and that it was refusing to use it.

Claude Code keeps a private temp directory named `claude-<uid>` on macOS and Linux, and it checks an existing one at startup. The `is not readable` refusal means the directory's mode may have been altered, or a component of the path denies search. Claude Code exits with code 1 and no session starts.

He has two direct fixes. One is to restore the permissions on the directory the error names and relaunch:

```bash
chmod 0700 /tmp/claude-501
claude
```

The other is to remove that directory and start Claude Code again.